After a colleague deleted a test database by accident, Mei decided that everything holding data on her team's Ankra clusters needed a copy she could bring back. She administers databases for a game studio and wants to know where such copies would be kept.

The Ankra plugin for Claude addresses this with the `ankra-backups` skill. Its purpose is to protect every stateful stack into a backup vault and to restore from it. Backup vaults are the S3-compatible buckets that cluster backups and migration data move through. The skill works with them by way of this command:

```
ankra backup vaults
```

The skill covers both directions Mei cares about: protecting a stack into a vault, and restoring from that vault after a loss. The same buckets also carry migration data, so they serve more than backups.